Stopping new sessions from referencing an agent, without disturbing the sessions already running on it, is done by making that agent read-only. The operation is called archive. It is one of the lifecycle operations for a Claude Managed Agents agent, together with update, which yields a new version, and list versions, which shows the agent's complete version history.